**How long does Claude's prompt cache last? I assumed cached prompts stuck around until I changed them.**

They don't. In the Claude API, the prompt cache, which holds processing work from one request so that later requests can reuse it, lives for 5 minutes by default. Caching therefore helps only if you resend the same content within that timeframe, which many applications do.

If your requests are spaced further apart, a 1-hour cache duration is also available. It costs more: the price of writing to the cache is higher for the 1-hour option. A workflow that repeats a long prompt every minute or two fits the default, while one that repeats it every 20 minutes would need the 1-hour duration to benefit.